**How do I turn off Continue with Claude for my connector? Is it instant?**

The sign-up dialog box is live on my listing and I want it gone while I fix a bug.

**Answer:** Contact Anthropic support and ask them to turn it off. That is how you disable the dialog box for sign-up from your connector, which is part of the signing in with Claude beta. The change isn't immediate. It takes about 2 hours, the same delay that applies when the dialog box goes **Live** and starts reaching your users. Plan for that window, since people who add your connector may still be offered **Continue with Claude** until the change takes effect.